A data analyst messages Marta, who runs developer tooling at a logistics firm, to ask what Claude Code configuration has been stored for the analytics team. Marta wants to read exactly what is saved for that one team without altering anything.

She uses the Get RBAC Group Claude Code Managed Settings endpoint of the beta Claude API. An RBAC Group is a role-based access control group, and this call retrieves a single group's Claude Code managed settings:

```
GET /v1/organizations/claude_code/managed_settings/rbac_groups/{rbac_group_id}
```

Marta replaces `{rbac_group_id}` with the ID of the analytics group. The ID at the end of the path is what makes this a lookup of one group. The same `GET` without it is a different operation, which lists the RBAC Groups that have Claude Code managed settings, highest precedence first.